**Where Claude Desktop learns which MCP servers to launch**

Claude Desktop can start local MCP (Model Context Protocol) servers on its own at every launch, and it reads the list of servers and their connection details from a JSON configuration file. On Linux the file lives in `~/.config/Claude/`. Windows keeps it in `%APPDATA%\Claude\`, and macOS keeps it in `~/Library/Application Support/Claude/`. In each of those folders, the file is named `claude_desktop_config.json`.